**Watching two Kubernetes event types over MCP**

Receiving both `k8s.oom_killed` and `k8s.pod_phase_changed` takes two separate MCP subscriptions, each with a cursor of its own for resuming. There is no defined way to cover both names with one subscription. A shared cursor across several names was raised as an open question, and adopting it would break the wire format. The single-name model is the one accepted in the Model Context Protocol's Events extension, SEP-3415, created on 2026-10-05.